Why does a header lookup for the token limit find nothing after an OpenAI SDK client switches its base URL to `https://api.anthropic.com/v1/`? The code is probably asking for `x-ratelimit-limit-tokens`, a header that Anthropic's OpenAI SDK compatibility layer leaves out of its responses. The limit is still reported by the Claude API under a shorter name without the word "limit" in the middle, `x-ratelimit-tokens`.